Five Etsy selling tasks each get a dedicated skill in one Claude marketplace plugin. Improving a listing from buyer comments is the job of use-reviews-in-listing, and summarizing reviews belongs to review-patterns. Public replies are drafted by reply-to-reviews, negative reviews go to handle-bad-review, and identifying which buyers are due a message falls to buyer-follow-ups. The plugin that bundles these five skills is Review Replies for Etsy.